Release notes for a mobile game live in a .md file and the translated menu strings in a .csv file. The developer of the studio's support bot assumes both need converting before Claude can read them. They don't, since .md and .csv files are already plain text, and Claude Platform offers two routes.

The first is to read the file and include its contents directly as text in the Messages API message. The second is to upload it through the Files API with an explicit `text/plain` content type, as in this Python call:

```python
uploaded = client.files.upload(
    file=("release_notes.md", open("release_notes.md", "rb"), "text/plain"),
)
```

The returned `uploaded.id` then goes into a `document` content block as `file_id`, so later requests don't resend the content. Both routes have Claude read the file as text. Analyzing a dataset is a separate case, handled by the code execution tool through a `container_upload` block.